**Half the catalog is missing**

Marcus wrote a Python script that indexes everything a museum's Model Context Protocol (MCP) server offers. It finishes without errors yet collects only part of the collection. Results arrive in pages, and each page gives a marker for fetching the next. His loop ends like this:

```python
if not cursor:
    break
```

The marker is a pagination cursor, and on one page the museum's server sent `""`. Python treats an empty string as false, so the loop stopped early.

The 2026-07-28 revision of the MCP specification clarified that an empty string is a valid pagination cursor: clients MUST NOT treat it as the end of results. The server did nothing wrong. Marcus rewrites the stop condition so that `""` no longer triggers it, and his script uses the empty string to request the next page like any other cursor.